An engineer for a pet-supply store wants what the assistant remembers about the business to be kept in lasting storage instead of only in the running process.

In `merchant_agent_sdk`, part of Anthropic's anthropics/commerce-agents repository, `make_options` returns a toolset alongside the options. That toolset holds the session's provenance state, the approval marks for staged changes, and a `MemoryStore` that lives in memory. A host with durable memory takes a different route: it constructs the toolset itself and passes in its own store.

```python
MerchantToolset(memory_store=...)
```

The host then builds the options the same way `agent.py` does, since that file is where `make_options` assembles them. For the engineer, this means reading `agent.py` and reproducing its setup around a toolset backed by her persistent store.